**Q: Inputs for a discovery hold in `/legal-response`?**

There are five. The `/legal-response` skill in Anthropic's Legal Productivity Plugin (repository anthropics/knowledge-work-plugins) tells Claude to gather these for a discovery hold, also called a litigation hold:

1. The matter name and reference number.
2. The custodians, meaning who needs to preserve.
3. The scope of preservation, given as date range, data types and systems.
4. The outside counsel contact.
5. The effective date.

The inquiry type is `hold` or `discovery-hold`:

```
/legal-response hold
```

Claude is told to check escalation triggers before generating any response. If, for example, the preservation scope is unclear or disputed, the skill has Claude stop and offer a draft for counsel review instead of a templated notice.